**I've used `us.anthropic.claude-sonnet-4-6` with Claude Code on Bedrock for a while. Mantle is the same catalog behind another endpoint, so the ID carries over, right?**

It doesn't carry over. The Amazon Bedrock Mantle endpoint has its own model lineup, which is separate from the standard Amazon Bedrock catalog. Inference profile IDs such as `us.anthropic.claude-sonnet-4-6` don't work on Mantle, and a model that Mantle doesn't serve produces a `400` that names the model ID.

If Claude Code connects without a gateway, switch to a Mantle-format ID that Mantle serves, or run Mantle alongside the Invoke API, which then receives the IDs in other formats. Behind a gateway, the gateway's operator can tell you which IDs to use.